`entra_scope` is a setting in the Claude for Office add-in manifest that changes the kind of Bearer token sent to the admin-hosted bootstrap endpoint: with it set, the token is an access token, not an ID token. The endpoint then validates that `aud` equals the API's Application ID URI (`api://<guid>`, not the client GUID) and that `scp` contains the defined scope or scopes. When `entra_scope` names more than one scope, `scp` is a space-delimited list. Checks on `iss`, `exp`, `oid` and the signature are unchanged.